Sessions removed partway through a project deletion do not come back when the request then fails. A 503 that carries no error code, or a 429, can follow a partial delete in which some sessions are already gone for good. This happens because a project with many sessions in claude.ai's new projects experience can require more than one call to Delete project, the Compliance API endpoint offered to Claude Enterprise organizations.